An existing key gains a new version whenever its name is reused in an Azure Key Vault create command. Keep that in mind while making the key for Claude's customer-managed encryption keys (CMEK), and make sure that the name you have in mind belongs to no other key in the vault. The flag that carries this name is `--name` on `az keyvault key create`.